Getting a first set of community legal skills through the Legal Builder Hub plugin begins with a question about what kind of lawyer the user is. That question belongs to a practice-profile interview, which goes on to recommend a starter pack of community legal skills and install it. The Claude marketplace listing calls this interview the cold start for the whole ecosystem, and the skill that conducts it is named cold-start-interview.